**How to set up the bioRxiv connector in Claude and Claude Code**

The bioRxiv connector lets Claude search, retrieve and summarize preprints (manuscripts shared ahead of peer review) from bioRxiv and medRxiv, often months before journals publish the work. It depends on Claude's support for remote connectors. The steps differ by who is doing the setup.

*Organization Owners on Team and Enterprise plans*

1. Go to Admin settings > Connectors.
2. Click "Browse connectors".
3. Click "bioRxiv".
4. Click "Add to your team".

*Individual Claude users*

1. Go to Settings > Connectors.
2. Find "bioRxiv".
3. Click "Connect".

*Claude Code users*

Add the life sciences plugin marketplace, then install the plugin from it:

```
/plugin marketplace add anthropics/life-sciences
/plugin install biorxiv@life-sciences
```

Restart Claude Code, and run `/mcp` to verify that the server is connected.

*First prompts to try*

Three kinds of work are typical, and each makes a good first request. Literature monitoring keeps you current in a rapidly evolving area: "Find all neuroscience preprints posted in the last 30 days related to Alzheimer's disease". Publication tracking shows which preprints reached journals: "Which bioRxiv preprints have been published in Nature journals in the past 6 months?" Funding agency output monitoring finds a funder's preprints by its ROR ID, an identifier for the organization, and follows their publication outcomes: "Show me bioRxiv preprints funded by the Wellcome Trust and track their publication outcomes".